**Q: Couldn't the MCP project have let people choose between submitting proposals as issues or as files? Why pick one?**

A: Keeping two overlapping canonical processes risked divergence and confused contributors. That's the reasoning in SEP-1850, the Model Context Protocol process proposal created 2025-11-20, which made markdown files in `seps/`, submitted by pull request, the primary way to handle SEPs (MCP proposals).

With one primary method, new contributors have less cognitive overhead, the body of SEPs stays consistent, and sponsors (the maintainers who champion proposals through review) have simpler upkeep. An issue remains an optional place for early discussion, just not the home of the authoritative text. SEP-1850 is Final and kept as a historical record, so it doesn't include later changes.